Amara is an Owner of her architecture firm's Claude Enterprise organization, which is eligible for the new beta. Several designers have complained that they can't put a cost code on their conversations, although they read that this became possible.

The cause is a default setting. Tagging chats and sessions, the beta Anthropic announced on December 11, 2026, starts switched off, and an Owner has to enable it. Amara goes to Organization settings > Organization > Tags, opens a tag, and sets Chats and sessions to Optional.

With that done, the designers can tag a chat, a Claude Code session, or a Cowork task by choosing + > Tags in the message box or typing /tags, then picking a value such as the cost code CC-1042.